**Q: What's an `org:admin` token, and when would I pick it over an admin key?**

It's one of the two credentials for managing a whole Claude Console organization; the other is a Console Admin API key. The token is short-lived, and it acts as a person or as a service account, whereas the key is a stored secret belonging to the organization. Choose the token when a person is working at a terminal, or when an automated job runs on a platform that has an identity provider. One limit to plan around: a token whose only scope is `org:admin` can't call Claude, so it won't send messages to a model.